**Q: After we updated Claude Code, our proxy in front of Bedrock began rejecting requests over a header it doesn't recognize. Options?**

You have two. Claude Code 2.1.347 (December 14, 2026) changed requests to Bedrock, Google Cloud and the Claude apps gateway so that they carry one more beta header. If a proxy refuses it, you can:

1. Configure the proxy to let the header through.
2. Drop the beta headers with an environment variable:

```
CLAUDE_CODE_DISABLE_EXPERIMENTAL_BETAS=1
```

Keep in mind that the variable drops them all, not only the header added in 2.1.347. If you control the proxy, the first option deals with just the new header.